Since Claude Desktop on 3P 20.3155.0, a widget (MCP App) from a server that Claude Code connects itself can call that server's tools in a Code session without a user click. To prevent calls to a particular tool, or to require a question every time, an administrator adds a permission rule for the tool, deny or ask respectively, to Claude Code's managed settings. Take care where a device or WSL distribution gets managed settings for the first time: skipping the procedure for adding a key can end WSL sessions or replace the policy Claude Desktop hands to Claude Code.